**The `[Pasted text #N]` placeholder in Claude Code**

A placeholder such as `[Pasted text #1 +120 lines]` is what Claude Code shows in the prompt in place of a large paste. It appears when the pasted text is longer than 800 characters or longer than three lines; either condition is enough. Its purpose is to keep the input box usable. Nothing is cut by the collapse: on submit, Claude Code sends the full content that the placeholder stands for.